**A colleague told me that with the Gem connection Claude can only read sequences, not change them. True?**

Your colleague is mistaken, judging by the tools in Gem's Claude marketplace listing. The Gem MCP, which links Gem recruiting data to Claude, has six sequence tools, and only two of them are `get_` tools: `get_sequence` and `get_sequence_tokens`. The other four are named for changes. `save_sequence` saves a sequence and `archive_sequence` archives one. Two editing tools address different parts of a sequence, with `edit_sequence_enrollment` for its enrollment and `edit_sequence_stages` for its stages. Those six make up a quarter of the 24 tools listed for the plugin.